**Researching many files without filling the main Claude Code context**

When a task requires reading large files but only the conclusions matter, Claude Code can keep those reads away from the main conversation. The work happens in a second, independent context window, and only a summary with a small metadata trailer comes back. An illustrative session shows the difference: 420 tokens of summary reached the main context, against 9,890 tokens spent in the other window. The feature that handles research this way is the subagent.